**Q: Something I've been curious about: a word like "quantum" can mean several things. How does Claude figure out which one I meant?**

Two stages of Claude's processing of an Anthropic API request handle this. In the embedding stage, Claude converts each token (a chunk of the input text) into an embedding, a long list of numbers representing all possible meanings of that word. For "quantum", those meanings include a discrete unit of physical quantity, quantum mechanics concepts, something extremely small or subatomic, and quantum computing applications. In the contextualization stage that follows, Claude refines each embedding based on the surrounding words to determine the most likely meaning in context. The numbers are adjusted so that the appropriate definition is highlighted.